Creators, samples and outreach each have dedicated tools in one Claude plugin for TikTok Shop sellers. Outreach is served by `get-outreach` and `get-outreaches`, and samples by `get-sample` and `get-samples`. The creator group is the largest of the three, with `get-creator`, `get-creator-list`, `get-creator-lists`, `resolve-creators` and `search-creators`. The plugin providing them is AfterShip Channels for TikTok Shop.